**Our long-running worker authenticates to the Claude API fine at startup with Workload Identity Federation, then later exchanges start returning 401. What should I look at?**

Check whether the worker is presenting an expired JWT. The exchange returns `401 authentication_error` when the `exp` (expiry) claim of the identity provider's JWT is in the past by more than the 30-second clock skew window.

Two things are worth confirming. First, make sure your identity provider is projecting a fresh token, so that the file on disk really changes before the old JWT expires. Second, make sure the Anthropic SDK is rereading the token file. The SDK rereads the path in `ANTHROPIC_IDENTITY_TOKEN_FILE` on every exchange so that tokens rotated on disk stay current, whereas `ANTHROPIC_IDENTITY_TOKEN` holds a literal JWT string.